**New to this. Could someone show a complete curl command for setting a workspace rate limit on the Claude API?**

This call goes to Set Workspace Rate Limits in the beta organization API and sets the `fast_itpmca` limiter type's override to 0:

```bash
curl https://api.anthropic.com/v1/organizations/workspaces/$WORKSPACE_ID/rate_limits/$RATE_LIMIT_ID \
    -H 'Content-Type: application/json' \
    -H 'anthropic-version: 2026-10-21' \
    -H "Authorization: Bearer $ANTHROPIC_API_KEY" \
    -d '{"limits": [{"type": "fast_itpmca", "value": 0}]}'
```

The endpoint's method is POST. `$WORKSPACE_ID` holds the workspace's ID, and `$RATE_LIMIT_ID` holds the `id` of the organization's rate-limit entry. Your API key travels as a Bearer token in the `Authorization` header. The `anthropic-version` header, shown here as `2026-10-21`, is optional. Replace the `type` and `value` with the limit you actually want.